Code that already holds a Google credentials object can give it directly to the SDK client for Claude Models on Google Cloud (Anthropic managed) at creation, except in Go, whose SDK lacks this choice. Ruby takes the object as `google_credentials`, PHP as `googleCredentials`, Java through `.googleCredentials()`, and Rust through `.auth(credentials)`. C# uses `GoogleCloudClientOptions.GoogleCredential`, TypeScript uses `googleAuth`, and Python uses `credentials`.